**Error instead of a re-create proposal in the Anthropic Terraform provider**

Normally, removing or archiving a managed object outside Terraform leads to a warning in the next plan and an offer to create the object again. If you see an error, look at the resource type and the credential. Missing federation resources, service accounts, and workspace service accounts produce an error when the provider authenticates with a login or federation profile that lacks one OAuth scope, `org:admin`.